Duplicated work and fractured team context are what Anthropic says follow when roles are unclear and people run fleets of personal AIs on the side. Metrics tracking is a common case, and a multiplayer agent (one AI model serving many humans at the same time) can handle it once so the whole team sees identical numbers. Humans often share threads with agents yet keep the roles only they can hold, which puts their judgment on the most important decisions. These points come from Anthropic's article "Building effective human-agent teams."